`assetClass` is a list query in the TRES Finance GraphQL API that returns the id, name and symbol of asset classes. The tres-report-create skill in the TRES Finance plugin for Claude Code uses it to obtain the asset-class id that the `COST_BASIS_INVENTORY` report requires:

```graphql
query { assetClass(limit: N) { results { id name symbol } } }
```